The MCP Agents Interest Group, a Model Context Protocol (MCP) community group, is facilitated by Luca Chang of Amazon Web Services, whose GitHub handle is @LucaButBoring. The group holds a Working Session every week for 30 minutes, devoted to technical discussion, research, and proposal review. Its meetings are published at meet.modelcontextprotocol.io.